**From Failing Tests to MCP: Stages of Vanta's Work with Claude**

Vanta's Claude customer case study describes how the trust management company developed automated compliance remediation, meaning generated instructions for fixing failed compliance tests. The account can be arranged in five stages.

1. **The problem.** Customers had failing compliance tests and did not know how to fix them, which Iccha Sethi, VP of Engineering at Vanta, said was compromising their security and compliance postures. Manual instructions were impractical to maintain across thousands of controls and multiple cloud providers.

2. **The insight.** Sethi credited an engineer with noticing that Vanta already tracked each customer's cloud provider. That knowledge could drive automatic generation of tailored solution templates or specific AWS CLI (command-line interface) commands.

3. **The switch to Claude.** According to Sethi, evaluation, testing and implementation together took under a week. The case study reports an implementation timeframe that fell from weeks to a few days.

4. **The MCP prototype.** Vanta deployed an internal prototype based on the Model Context Protocol (MCP) that instantly answers questions about failing controls and remediation steps. At the time of the case study, a public MCP server to extend those capabilities was in development.

5. **The plans.** Sethi said Vanta was exploring how to expand its MCP server integration to consumer-facing APIs and existing developer tools. The workflows envisioned had agentic coding tools automatically fetching remediation instructions or highlighting compliance issues that need attention. Sethi called generative AI in this field “a shift-left approach, where compliance merges with security to become real-time and proactive.”